A consultancy builds a code-review bot for three clients, and each reaches Claude differently: one directly, one through AWS and one through Google Cloud. The lead engineer needs to know whether an agent that clones repositories and opens pull requests can be offered to all three, and how mature it is.

The feature is GitHub access in Claude Managed Agents, which mounts a repository in a session sandbox and connects to the GitHub MCP server for pull requests. It is available on three platforms:

- Claude API
- Claude Platform on AWS
- Claude Models on Google Cloud (Anthropic managed)

The status is beta on each of them, and GitHub access is in beta on every model, so choosing `claude-opus-5-6` or `claude-sonnet-5-6` doesn't change that. She should confirm that the AWS and Google Cloud clients use those named offerings. Requests require the beta header `managed-agents-2026-04-01`.